# Questions and answers: SSH credentials that Claude Desktop touches on a Windows device

*Does Claude Desktop change the permissions on a private key file?*
It can, when an SSH remote session uses the OpenSSH client. `ssh` disregards a private key that is readable by any account other than the user, SYSTEM, or Administrators. After such a file causes a failed sign-in, the app tightens the access list where it is able to, reconnects, and logs the list before and after in `ssh.log`.

*Where does the converted copy of a PuTTY `.ppk` key go?*
Claude Desktop 18.35363.0 or later puts the OpenSSH-format copy in `ssh\ppk-keys` inside its application-data directory. It stays while any saved connection names the `.ppk` file, and only the user, SYSTEM, and Administrators can open it.

*Is that copy encrypted?*
It is encrypted only if the original key has a passphrase, and then the same passphrase protects it.

*Does `disableSshSavedPasswords` erase stored host passwords?*
No. With that setting on, the sign-in dialog loses its remember-password checkbox and the app no longer uses saved passwords to connect to a host, but existing ones remain stored.

*How does a user delete one?*
In the environment picker, the user hovers over the connection, clicks its gear icon, clicks **Edit connection…** if that appears, and clicks **Forget** beside **Password saved**. Should **Forget** be hidden on a version before 18.19841.0, the user removes the connection, or updates Claude Desktop when the connection comes from `sshConfigs`.

*Does removing a connection always delete its password?*
It does unless a second connection in the app uses the same **SSH host** and **SSH port**.